**Q: About to create the key for a brand-new root, and I've gone with the "Your own CA" option on our MCP tunnel in Claude Enterprise. My plan was RSA with a passphrase on top. Any objections?**

Two. Under the **Your own CA** certificate option, the key of the certificate authority (CA) must be ECDSA only, so RSA is out. It also must have no passphrase.

Since the CA is new, generate an ECDSA key on P-384, which is the choice to use for any new CA on a Claude Enterprise MCP tunnel. The named curves P-256 and P-521 also meet the curve rule. An RSA key for the CA, at 2,048 bits or larger, is allowed only with the other option, **Your own server certificate**.